**Q: Before replaying captured Claude requests for a preserved-thinking measurement, I tidied up the tool descriptions and shortened the system prompt. Harmless?**

Not harmless; restore the originals. Preserved thinking compares the `system` prompt, the `tools` and every earlier message with what each thinking block's signature recorded. Your cleanup is itself an edit to that compared prefix, so the replay would no longer measure what production does. All three fields must go out exactly as captured. Limit changes to what sits outside the prefix: the beta header `thinking-binding-controls-2026-08-01`, the `block_binding` field, `max_tokens`, `stream`, `tool_choice` and the thinking configuration. Apart from such outside-the-prefix settings, the request should match what production sent.